**`CronDelete` output in the Claude Agent SDK for TypeScript**

`CronDelete` returns the `id` of the scheduled job it deleted, in an object that the TypeScript Agent SDK types as `CronDeleteOutput`. A second field, `endedLoopWakeup`, is optional and can only be `true`. It is present when the deleted job was a wakeup, for example one that the `ScheduleWakeup` tool set. That field requires Claude Code v2.1.321 or later.

```typescript
type CronDeleteOutput = {
  id: string;
  endedLoopWakeup?: true;
};
```